**Q: I'm new to Claude and mostly need help squashing bugs and tidying up slide decks and spreadsheets. Am I right that Claude Sonnet 5.5 is meant for that sort of thing?**

Yes, those jobs are on Anthropic's own list. According to Anthropic, Claude Sonnet 5.5 is strongest in three areas: well-scoped everyday tasks, fixing bugs, and producing polished documents, slides, and spreadsheets. Bug fixing is named directly, and decks and spreadsheets fall under the third area. For general work, the qualifier "well-scoped" is part of the claim, so the stated strength is everyday tasks with clear boundaries. Anthropic presents Claude Sonnet 5.5 as a faster, lower-cost complement to Claude Opus 5.5.